# Code review: upgrading Claude Managed Agents sandboxes on EKS

This change upgrades two releases of the `cma-sandboxes` Helm chart, `cma` and `cma-second`, which run self-hosted Claude Managed Agents sandboxes for two environments on one EKS cluster. The team mirrors the images. Both releases share `cma-values.yaml`, and this is the proposed excerpt:

```yaml
platform: eks
runtimeClass:
  create: false
image:
  tag: 0.1.0
```

**Blocking: delete `runtimeClass.create` from the file.** The author added it because Helm refuses to let `cma-second` create a RuntimeClass that `cma` already owns. But `cma` reads this file too. Its next upgrade would remove the RuntimeClass, a whole-cluster object that the sandboxes of both environments run under. Leave the setting out so that `cma` goes on creating it, and pass `--set runtimeClass.create=false` on the `helm install` and on every `helm upgrade` of `cma-second`.

**Blocking: `image.tag` still names the running tag.** The description says the newer images were pushed to the mirror over `0.1.0`. Images pushed under the tag the cluster already runs restart nothing. The old images stay up while `helm upgrade` reports success. Push the newer images under the newer release's version before upgrading, and change `image.tag` to match. The same care applies to a file that pins the two image digests: a newer chart names its images by its own version, and old digests keep the old images running until they are replaced.

**Requested: finish the runbook.** For `cma`, the command is:

```sh
helm upgrade cma oci://us-docker.pkg.dev/anthropic-public-registry/sandboxes/charts/cma-sandboxes --version <newer version> --namespace cma -f cma-values.yaml --wait
```

Add a last step that runs `preflight` again, built from the newer release's tag.